If your application already stores text as an ordered list of pieces, it is convenient for Claude's references to come back as positions in that same list. One document format on the Claude API works this way: the pieces are left unsplit, and a reference names a range of them, numbered from 0 in the order of the list you supplied. A reference starting at 1 therefore begins at your second piece. In the citations feature, this is the behavior of a custom content document and its content block index range.